A hotel concierge chatbot on Claude Sonnet 5 has a very long system prompt covering amenities, policies and local tips. Guests asking when breakfast ends wait while the model reasons first, and the developer doesn't want to lose reasoning on harder requests.

Adaptive thinking, which is on by default in Claude Sonnet 5, has triggering behavior that responds to prompting. Large or complex system prompts can lead the model to emit thinking blocks more often than wanted. Added guidance steers that down without disabling the feature:

```text
Thinking adds latency and should only be used when it will meaningfully improve answer quality, typically for problems that require multistep reasoning. When in doubt, respond directly.
```

After adding it, the developer should measure the effect on performance, as with any prompting change. For the concierge, that means testing both the quick questions and the complicated ones.